**Slack Enterprise Grid in a full Claude Tag audit**

A connected Slack Enterprise Grid adds a step to an every-channel audit with the Claude Tag API (beta, Claude Enterprise organizations only). Beyond calling List Slack Channels for each workspace, the auditor lists the channels stored under the Grid's ID. The step applies only to organizations that connected a Grid, and, as with the audit's other lists, every page has to be read.